Validity rules for the Safety Case response file in Enterprise Frontier Safeguards (beta) cover both content and storage. The file, which reports your investigation of a set of messages to Anthropic, may hold only `schema_version`, `case_id`, `submitted_at`, `determination`, `policy_categories`, and `verdicts`. Any other field makes it invalid. It must also be plain JSON of at most 256 kB with no key appearing twice, and it must use the bucket's default encryption.